**How to estimate what batch processing could save on the Claude API**

Batch processing lowers what Claude API requests cost and adds latency, so it suits only work that can wait. Its savings ceiling, meaning the most it could take off the bill, is 50% of the spend on standard-tier traffic that no one is waiting on. The batch discount should be confirmed against Anthropic's current Pricing page before computing, and the lever should be dropped if the target platform doesn't support it.

The difficult part is finding the eligible spend. A usage profile grouped by model shows where money goes, but it hides whether a person was waiting for any given response. Segment the traffic before multiplying anything:

1. Group usage by `service_tier`. This shows what already runs through batch, which has no further batch discount to gain.
2. Narrow the `time_bucket_width`. Finer buckets expose spikes that recur on a schedule.
3. Ask the application's owner which traffic can wait. Usage data suggests candidates, and the owner knows which of them tolerate delay.
4. Take half of the standard-tier spend that survives these steps.

Next, judge whether the number justifies further work. A lever earns an eval cycle (a round of paid validation runs against a quality test) only when its ceiling is more than a small fraction of the bill and would repay the runs and effort involved. On an application where nearly every request has a user waiting, the batch ceiling fails that test, and leaving it off the shortlist is normal: most levers find no place on any one workload.

If batch does make the list, report the 50% figure as an expectation for planning. Only the spend measured while validating the change counts as the outcome.